**`vimInsertModeRemaps` and Vim mode keys in Claude Code**

`vimInsertModeRemaps` is a Claude Code setting added in version 2.1.208. It maps two-key insert-mode sequences, such as `jj`, to Escape in vim mode, Claude Code's vim-style editing mode. A later release, Claude Code 2.1.211, adjusted vim mode again: `s` (substitute char) and `S` (substitute line) were changed to work in NORMAL mode, matching vim behavior.